A startup founder, Aisha, still runs sales calls herself. Facts about the account are useful to her, but she mainly wants to know what to say, what pushback to expect and what to aim for.

After researching the account and attendees, the call-prep skill in the Common Room plugin for Claude synthesizes four things:

1. The call objective: discovery, demo, expansion, renewal or QBR.
2. 3–5 talking points, each grounded in a specific signal. With company context, meaning what Aisha's company sells and who it sells to, the points are also tied to her product.
3. 2–3 likely objections or topics the customer may raise.
4. A recommended outcome for the call.

Because each talking point rests on a signal, Aisha can see the evidence behind it. The skill's reference file `references/call-types-guide.md` gives guidance on tailoring prep to discovery, expansion, renewal and QBR calls.